**`claude gateway --config`**

The command `claude gateway --config gateway.yaml` starts the Claude apps gateway with the YAML file that defines the deployment. The gateway reads that file once, at startup.

```
claude gateway --config gateway.yaml
```

A complete example `gateway.yaml` is available as a starting point. It sets the core sections and leaves the four HTTP tuning blocks, `access_control`, `limits`, `timeouts` and `rate_limits`, at their defaults. The example isn't meant to run unchanged: copy it, delete the parts your deployment doesn't need, and fill in your own values.